Claude Cowork's built-in browser, the side-panel browser that Claude uses for web tasks, is rolling out gradually to Cowork in Claude Desktop for macOS, Windows and Linux (beta). It covers the Pro, Max and Team plans. Enterprise plans get it only where an owner has enabled it. Since the rollout is gradual, an eligible user who doesn't see the browser yet can check back in a few days.